**Q: We're moving our MCP connector app to Claude Sonnet 5.6. Are there extra checks on server names, and do they touch the conversation history we resend?**

Yes to both. On Claude Sonnet 5.6 and Claude Opus 5.6, the Messages API checks MCP server names when you use the MCP connector (beta). The check includes names inside `mcp_tool_use` blocks, the response blocks recording Claude's MCP tool calls, when you send them back.

A name is rejected if it is empty, too long, or contains an unsupported character, such as the colon in `localhost:8080`. The rejection is a 400 response with error code `mcp_server_name_invalid`, and its message states the limits. Each of the two models has a migration guide covering how to rename a server in a running conversation.